A copywriter returns from lunch and finds that Claude Desktop has restarted on its own. Just before she left, a dialog asking for a restart had covered the app. A colleague saw the same dialog last month with no countdown at all.

Both cases come from how Claude Desktop applies managed configuration changes that need a restart. The administrator's `relaunchEnforcementHours` key (since version 1.40609.0, 24 hours by default, range 0–336) sets how long users can keep working after such a change. Once that time is up, a restart dialog blocks the app, and the app restarts by itself after 2 minutes with no activity and no running task. Her lunch break met both conditions.

The colleague's case is an exception. When an MDM (device management) profile that sets more than app-behavior keys first reaches a running app, the restart dialog can show with no countdown.